Sometimes a tracker or form that began as an interactive page in Claude needs to run as your own software, outside Claude. The path has two steps. First, ask Claude for the code behind the custom artifact. Second, take that code and develop the complete version in Claude Code.